A value shaped like `arn:<partition>:s3:::<bucket_name>`, with the partition of the bucket's region after `arn:` and the bucket's name at the end, is how Claude Platform on AWS identifies certain External Storage (a beta Claude API feature for buckets in an organization's own cloud account). The format applies when `provider_config.type` is `aws`. For such storage, this ARN is the External Storage ID, used where an `estrg_` ID would otherwise go.